Listening to a mono recording of raw PCM audio saved from a Zoom Video SDK session on Windows means giving the player the format: signed 16-bit little-endian samples, 32000 Hz and one channel. The Raw Audio Capture example in the Zoom plugin, from Anthropic's knowledge-work-plugins repository, does this for a file called `audio.pcm` using FFplay:

```cmd
ffplay -f s16le -ar 32000 -ac 1 audio.pcm
```